**I'm new to the Anthropic Terraform provider. When I add a service account to a workspace, what roles can I choose from?**

You choose the role with the required `workspace_role` argument of the `anthropic_workspace_service_account` resource, which is the resource that adds a service account to a workspace. It is a String with four available values: "workspace_admin", "workspace_developer", "workspace_restricted_developer" and "workspace_user". The role applies to the service account in the workspace named by `workspace_id`. For example, to assign the restricted developer role, set this line in the resource block:

```terraform
workspace_role = "workspace_restricted_developer"
```

The provider is in public beta, so breaking changes may require updates to your configuration.